Suppose an organization on Claude Platform creates workspaces often and wants its chosen setting for Anthropic Human Review, Anthropic's review of automated safety findings, enforced on each new one. The organization's Data retention page (platform.claude.com/data-controls/retention) offers a control that applies across new workspaces. That control is a workspace policy.